**Which systems did TAMKO hook Claude up to, and how?**

TAMKO Building Products connected Claude to four kinds of systems: SAP, Salesforce, the systems that record sensor data from its plants, and the SharePoint libraries that hold its manuals and procedures. CEO David Humphreys said the roofing manufacturer made these connections using the Model Context Protocol (MCP) and Retrieval Augmented Generation (RAG). He explained the effort by saying that "AI is only as useful as what it can see," and he named data as the first practical step for other companies.